**An empty `sshHostAllowlist` in Claude Desktop**

`sshHostAllowlist` is the managed setting that names the hosts Claude Desktop accepts for SSH sessions. An empty array still counts as a list, and no host matches it:

```json
{
  "sshHostAllowlist": []
}
```

Leaving the key unset has the opposite result, because an unset key restricts nothing. To turn SSH sessions off, set the empty array in every managed source, which means server-managed settings as well as the managed settings on each computer.